**Our project's CLAUDE.md has turned into one giant file that five people fight over. Does Claude Code have a way to break it up?**

Yes: the `.claude/rules/` directory. For larger projects, you can spread your instructions across multiple files there instead of keeping everything in a single CLAUDE.md. Separate files keep the instructions modular and make them easier for a team to maintain.

Rules offer a second benefit. You can scope a rule to specific file paths with the `paths` frontmatter field, and Claude Code then loads it into context only when Claude works with matching files. Instructions that concern one part of the codebase stay out of unrelated work, which reduces noise and saves context space.